A process planner sees 0.12 in a run time column and assumes it means hours, since that feels about right for the part. A colleague insists it means minutes.

The data-consolidate skill in Anthropic's Claude for Manufacturing plugin refuses to settle this by the number. It tells Claude to read a routing's or operation actuals file's time unit from the header, such as `setup_hours` or `run_min_per_unit`, or from a unit column. The size of the value is never used, because 0.12 is a plausible run time in hours and in minutes alike.

If the planner's file has neither a unit in the header nor a unit column, the unit is recorded as `undeclared` and the row is flagged. The two colleagues would then see the gap marked in the dataset rather than a guessed unit.